Crossword constructors return to a puzzle-building tool on unpredictable days, and its developer needs one database column saying how long Claude's word-list files remain reachable. Those files live in a container of the code execution tool, and two separate timers govern it. About 5 minutes without activity causes the container to be checkpointed, which loses nothing permanently: a request carrying the container ID in its `container` parameter restores it. The hard limit falls 30 days after creation, when the container expires and can no longer be reused.

The tempting value to store is `expires_at` from the response's `container` object, but that timestamp is a shorter rolling value that doesn't report the 30-day limit. The column should instead hold the time the container was created plus 30 days.